A log summarizer on Claude Haiku 5.5 keeps one running conversation per incident, and costs for the longest incidents exceed the developer's spreadsheet estimate. Those prompts have passed 100,000 tokens. Over that size, Claude Haiku 5.5 requests on the Claude API are billed at its long context prices, so the estimate needs those rates.

Anthropic's October 2026 Messages API test gives reference points at that size. On a 101,000-token conversation with the 5-minute prompt cache, the prompt side of one Claude Haiku 5.5 request cost $0.063 after a system prompt edit, $0.052 after a top-level effort change, and $0.005 when it read the cache. The edit rewrote everything, and the effort change rewrote 81,000 tokens. Leaving the system prompt and top-level effort fixed during an incident keeps requests on the cheap read.